A junior developer opens her first pull request at a new job and is told in chat to "see what Claude said." She looks at the GitHub page and isn't sure where the feedback lives or which item to fix first.

Her team uses Code Review, the Claude feature for Team and Enterprise plans that reviews GitHub pull requests. Its findings appear in three places. Inline comments sit on the affected lines, ranked by severity. The review body carries a summary. A check run named **Claude Code Review** also appears on the pull request, with the findings listed in its details.

She can read the summary for an overview, open the details of the **Claude Code Review** check run for the list, and then work through the inline comments beginning with the most severe.